Source code reaches a Claude Managed Agents container at session creation, when the developer supplies a repository URL, a token and optionally a branch. The agent can then read, edit, commit and push with `git` through `bash`. Several repositories need one entry each, and changing the mounted set requires a new session. In the Python SDK, each entry is a `github_repository` resource, passed to `client.beta.sessions.create` like this:

```python
resources=[{
    "type": "github_repository",
    "url": "https://github.com/owner/repo",
    "authorization_token": os.environ["GITHUB_TOKEN"],
    "checkout": {"type": "branch", "name": "main"},
}],
```

This example reads the token from the `GITHUB_TOKEN` environment variable and checks out `main`.